Matching the call's ID is not enough when answering a desktop action from `computer_toolset_20260801` on the Claude API. The result also has to say which toolset it belongs to, and that label must agree with the originating `tool_use` block; a missing or mismatched label gets it rejected. A valid acknowledgment reads `{"type": "tool_result", "tool_use_id": "toolu_...", "toolset_name": "computer", "content": [{"type": "text", "text": "OK"}]}`. The label in question is the `toolset_name` field, copied from the call as `"computer"`.